**`File: csvFile` in a `Files.Upload` call (Anthropic Go SDK, beta)**

The `File` field of `anthropic.BetaFileUploadParams` accepts an open file handle, such as the one `os.Open` returns. A typical upload for a Claude Managed Agents session opens `data.csv`, defers its `Close`, and passes the handle to `client.Beta.Files.Upload`. Errors are checked twice, once after the open and once after the upload.

```go
csvFile, err := os.Open("data.csv")
if err != nil {
    panic(err)
}
defer csvFile.Close()

file, err := client.Beta.Files.Upload(ctx, anthropic.BetaFileUploadParams{
    File: csvFile,
})
if err != nil {
    panic(err)
}
fmt.Printf("File ID: %s\n", file.ID)
```